Each month Luis, who administers Claude Enterprise for an engineering firm, assembles a sheet of usage and cost per employee by hand. He would rather have a Java job fetch it, and manage groups, roles and plugins from the same program.

The Admin API in the Anthropic Java SDK gained these in version 2.67.0, released on 2026-09-30. That release added Claude Enterprise analytics, spend limits, and RBAC (role-based access control) groups and roles. It added per-user usage and cost reports to the Admin API analytics, which is the data on Luis's sheet. It added Plugins and Plugin Marketplaces, and allowed removing a plugin's org-wide installation setting. It also made the Organization API endpoints generally available.

To list spend limits, Luis needs one release more: version 2.68.0, also dated 2026-09-30, added the list spend limits endpoint.